**Q: I've read that in the Zoom plugin's Android design for the Meeting SDK, the signature comes from a backend rather than from the app. Have I got that right?**

You have. The partner-built Zoom plugin in Anthropic's knowledge-work-plugins repository defines a backend signing service as one of four layers for Zoom Meeting SDK Android apps, and it describes that service's job as "short-lived signature/JWT issuance". Note the word short-lived: it is part of how the plugin's guide describes what the service issues. Issuance is assigned to this backend layer and not to the app UI, meeting orchestration or SDK facade layers. One reason the guide gives for splitting the layers this way is that it keeps the SDK secret server-side.